The Claude Pro plan may carry additional usage limits beyond its five-hour limit and weekly limit. Anthropic can apply these at its discretion, for example weekly and monthly caps or limits on model and feature usage. Their purpose is to manage capacity and ensure fair access for all users. Uninterrupted service is not guaranteed on Pro.